**`Managed settings (remote)` in `/status`**

The `Managed settings (remote)` line reports the outcome of Claude Code's fetch of server-managed settings, the configuration that an organization delivers from Anthropic's servers. Besides appearing in `claude doctor` on Claude Code v2.1.248 or later, it shows up in `/status` during a running session under certain conditions. `/status` includes it after a failed fetch. It also includes it for some, though not all, reasons that a fetch gets skipped, for example a third-party provider variable or a custom `ANTHROPIC_BASE_URL` exported in the user's shell.